`_state.json` stores loop state and report config for eval hill-climbing on a Claude-powered app. Its only required contents are the split ids, `train_ids` and `test_ids`; everything else is optional. `metrics` and `perf_fields` override what the report infers from the data. `best.round` is 0-indexed, so 0 refers to the baseline.

```json
{ "best": {"round": 1, "test_score": 0.70},
  "train_ids": ["case_01", ...], "test_ids": [...],
  "perf_fields": [
    {"id": "cost_usd", "label": "Cost", "unit": "$"}
  ] }
```